**Q: I set an ask rule in Claude Code, but a mod called that tool and I never saw a prompt. Why? Can I still block it?**

A mod's own tool calls, made through `$.tool.call` or `$.mcp.call`, stopped raising permission prompts in Claude Code 2.1.321 (November 9, 2026). The change applies even under your own ask rules, and also in `dontAsk` mode and `-p` runs. An ask rule therefore won't pause a call that the mod itself makes. You can still block such calls, because deny rules and organization policy continue to apply to them. If a mod should never use a particular tool, write a deny rule for it in place of the ask rule.